**Where well positions and plate barcodes go in ASM**

A well position like A1 (`location identifier`) and a plate barcode (`well plate identifier`) describe the sample, so they cannot sit flat on an Allotrope Simple Model (ASM) measurement. The same holds for `sample identifier`, `written name`, `batch identifier`, `description` and `sample role type`, which covers standard, blank, control and unknown. A measured value such as `absorbance` remains on the measurement with `measurement identifier`. The Bio-Research plugin's instrument-data-to-allotrope field classification guide requires the sample fields to be nested in `sample document`:

```json
"sample document": {
  "sample identifier": "Sample_A",
  "location identifier": "A1",
  "well plate identifier": "96WP001"
}
```